**If we change our minds in six months, we can just detach our encryption key from Claude and go back, right?**

No. With customer-managed encryption keys (CMEK) in Claude, the commitment is permanent. After a key has been attached to a Claude Platform workspace, you can neither remove it from that workspace nor replace it with another key. Claude Enterprise has the same rule at the organization level: once the key is added, it can't be removed or replaced.

The key's survival matters too. Should the key be deleted, Anthropic has no way to recover the data it protects. Settle on the key you intend to keep before you attach or add it, and on Claude Enterprise use a separate organization if you only want to try CMEK out.